**How fresh is the charity data from the Benevity connector? I figured Claude was reading an old snapshot.**

It isn't working from a snapshot. When you use the Benevity connector, Claude accesses Benevity's database of verified nonprofit organizations in real time. The organization profiles in that database, which cover mission statements, program descriptions, and geographic focus, are updated regularly. These are two separate points: "real time" describes how Claude reaches the database, and "updated regularly" describes how the profiles themselves are maintained. The connector can be used on any paid Claude plan (Pro, Max, Ultra, Team, or Enterprise).